# Reverse lookup: which executors accept a given advisor model

The Claude API advisor tool (beta) involves two models. The executor is the request's top-level `model`, and the advisor is the `model` field inside the tool definition. The advisor must be at least as capable as the executor, and an invalid pair returns `400 invalid_request_error`. Pairings are usually read from the executor's side, but a team that has already chosen its advisor needs the opposite view.

This page covers seven executors: `claude-haiku-4-5`, `claude-sonnet-4-6`, `claude-sonnet-5`, `claude-haiku-5-5`, `claude-opus-4-6`, `claude-opus-4-7` and `claude-opus-4-8`.

**Accepted by all seven.** Thirteen advisors work with every one of them: `claude-mythos-5-2`, `claude-fable-5-2`, `claude-mythos-5-1`, `claude-fable-5-1`, `claude-mythos-5`, `claude-fable-5`, `claude-opus-5-6`, `claude-sonnet-5-6`, `claude-opus-5-5`, `claude-opus-5`, `claude-opus-4-8`, `claude-opus-4-7` and `claude-sonnet-5-5`. For Opus 4.7 and Opus 4.8 executors, those thirteen are the whole list.

**Accepted by some.** Four more advisors have narrower reach:

| Advisor | Executors that accept it |
|---|---|
| `claude-sonnet-5`, `claude-haiku-5-5` | `claude-haiku-4-5`, `claude-sonnet-4-6`, `claude-sonnet-5`, `claude-haiku-5-5`, `claude-opus-4-6` |
| `claude-opus-4-6` | `claude-haiku-4-5`, `claude-sonnet-4-6`, `claude-opus-4-6` |
| `claude-sonnet-4-6` | `claude-haiku-4-5`, `claude-sonnet-4-6` |

Only Haiku 4.5 and Sonnet 4.6 executors appear in every row, which gives them the widest choice: seventeen advisors. An Opus 4.6 executor has sixteen, and Sonnet 5 and Haiku 5.5 executors have fifteen.

One asymmetry is easy to miss. An Opus 4.6 executor may consult Sonnet 5 or Haiku 5.5, yet neither of those, acting as executor, may consult Opus 4.6.

A valid pair can still return the 400 for another reason. Claude Opus 5.6 as advisor requires data retention, so an organization that doesn't meet that requirement should use `claude-opus-5-5`.